**Q: I'd have guessed a branding skill was all visuals. Does the applying-brand-guidelines example in claude-cookbooks say anything about how the writing should sound?**

It covers the writing too. The example skill sets a tone of voice with four qualities: professional (formal but approachable), clear (avoid jargon and use simple language), active (active voice, action-oriented) and positive (focused on solutions and benefits). It also supplies standard phrases for its made-up sample company, Acme Corporation. The openings are "At Acme Corporation, we...", "Our commitment to innovation..." and "Delivering excellence through...". The closings are "Thank you for your continued partnership.", "We look forward to serving your needs." and "Together, we achieve excellence."